**Comparing the Two Skills in the PayPal Plugin for Claude**

Developers who integrate payments, subscriptions, invoices, disputes and more through PayPal's APIs and MCP (Model Context Protocol) server can use the PayPal development plugin, found in the Claude plugin marketplace on claude.com. It ships with two skills whose subjects overlap but whose purposes differ.

| | paypal-best-practices | paypal-routing |
|---|---|---|
| Purpose | Provides PayPal integration guidance, code examples and best practices | Routes PayPal developer questions |
| Billing term listed | invoicing | invoices |
| SDK terms listed | JS SDK v5, JS SDK v6 | SDK, v5, v6 |

**Shared subjects.** Both skills name checkout, subscriptions, disputes, webhooks, Venmo and BNPL (buy now, pay later). Each also covers invoices and versions 5 and 6 of the SDK, in the wordings shown in the table.

**Further uses of paypal-best-practices.** Its listed uses also include card fields, Pay Later, payouts and APMs (alternative payment methods).

**Further topics of paypal-routing.** Its listed topics extend to PayPal payments, Fastlane, Braintree Fastlane, braintree-web and accelerated guest checkout.

The difference between the two lies in what each skill does with a subject. On webhooks, for example, paypal-best-practices is the skill that offers guidance and code examples, whereas paypal-routing is the one that routes a developer's question on the subject.